Sarah Kummerfeld, Chief Scientific Officer of the Garvan Institute of Medical Research, was asked in Anthropic's customer Q&A about Claude what the institute's adoption meant for drug development. She answered that the percentage of drugs passing every stage and reaching the market is tiny compared with the number in research and development. In her view AI helps in two ways. It screens hypotheses better, so that lab time isn't spent on things going nowhere, and it integrates many different data sets in ways that weren't possible before.